A wedding photographer tried tracking her money in Claude for a season and has decided to go back to her spreadsheet. Four banks are connected, and she wants all of them cut off at once.

Quitting Personal Finance, Claude's beta for Pro, Max, and Ultra plans in the US, means unlinking every bank. She opens the Personal Finance page, then her linked accounts: on the web and Claude Desktop through the three-dot menu ("...") and "Manage linked accounts," on iOS and Android through the gear icon. There she selects "Unlink all banks." Because that removes her last bank, the dashboard resets for good, deleting her widgets, their settings, and her setup answers.

A second route is my.plaid.com. Plaid is the network that connects Claude to banks, and this is its own site for managing connections, where she can disconnect Claude.